`oauth_app_id` is the body field that carries your app's client ID to the Claude API's unlink endpoint, `POST /v1/user_profiles/{id}/unlink` on `api.anthropic.com`. The call belongs to Linked billing (Claude Platform OAuth, beta) and ends every connection of that app on the user profile in the path. A connection is the record tying a customer's Claude organization to the profile. A revocation request sent with `user_profile_id` ends the same set. The response's `revoked_connection_ids` is empty if no connection was active.